`client.beta.sessions.threads.list` in the Python SDK lists all threads of a Claude Managed Agents (beta) session, given the session ID. Each item exposes `thread.agent` and `thread.status`. The loop below labels advisor threads by the agent's type and every other thread by the agent's name.

```python
for thread in client.beta.sessions.threads.list(session.id):
    agent = thread.agent
    label = agent.type if agent.type == "advisor" else agent.name
    print(f"[{label}] {thread.status}")
```